**Walkthrough: following the weekly digest build in "Building your first workflow with Cowork"**

Anthropic's webinar "Building your first workflow with Cowork" takes 45 minutes and is organized around a single live project, a personal weekly digest made from scratch in Cowork. An attendee can follow it in these steps.

1. **Arrive prepared.** Have connectors ready to connect. Anthropic says the session is most valuable for people who do so.

2. **Build along.** The hosts construct the digest live, and the exercise is hands-on. The digest gathers three kinds of material for the week: your priorities, your calendar and your updates.

3. **Learn to read permission requests.** Cowork can request a permission from the user. In a part called "Permissions, demystified," the webinar explains what Cowork is asking for when such a request appears and what to look for before approving it.

4. **Schedule the result.** Under the heading "Making it stick," the hosts show how to turn the digest into a scheduled task, so that it runs automatically every week.

5. **Check your organization's setup.** The same part of the webinar shows where to find what is enabled for your organization.

6. **Ask questions.** A Q&A comes after the live build-along.